**Q: I run paid campaigns and want to know which clicks go nowhere. How would the PaidSync.ai Google Analytics plugin spot wasted paid traffic?**

Google Analytics Skills by PaidSync.ai, a plugin in the Claude marketplace, includes a skill named `ga4-paid-traffic-quality` for this purpose. It finds paid traffic that Google Analytics 4 (GA4) shows as wasted. The skill looks at paid sessions by source, medium, campaign and landing page, and picks out those with low engagement or no key events. It also looks for bot-like bursts of traffic and for campaigns that GA4 cannot name. The plugin's skills can work from your GA4 exports or live through the bundled PaidSync connector.